A QA lead wants to test a reworked plugin marketplace before it merges, and later to check the exact commit her team tagged for release. She has been pushing changes to the default branch just to get them checked.

The optional `ref` body parameter of Validate Plugin Marketplace Repository removes that workaround. This Plugins API endpoint (`POST /v1/organizations/plugin_marketplaces/validate_repository`, Claude Enterprise organizations only) takes `ref` in two forms: a branch name, in which case the tip of that branch is validated, or the full 40-character SHA of a commit.

```json
{
  "repository_url": "https://github.com/example-org/example-marketplace",
  "ref": "9fceb02d0ae598e95dc970b74767f19372d61af8"
}
```

When `ref` is omitted, the endpoint reads the branch that a synchronization into claude.ai would read, usually the repository's default branch. If that turns out not to be the default branch, the report's `ref` field says which branch was read.